A fraud operations lead touches every step of every investigation and asks where a person's judgment is really required. Satispay, the Italian payment network, was testing that question in two pilots with Claude, according to Anthropic's case study. Agentic fraud investigation moved a workflow tied directly to financial loss from human-in-every-step to agent-led, with people kept in the loop on the decisions that warrant it. The other pilot, issue-to-PR automation, had Claude draft pull requests (proposed code changes) from tickets filed by other teams, while engineers owned the review and the merge. Chief Technology Officer Fabio Rapposelli said the focus was on automating the task and keeping a human in the loop for critical decisions. "The work ahead is understanding which decisions genuinely need a person, and which ones we've simply been used to making ourselves," he said.